Once an Anthropic organization starts using a bucket, that bucket belongs to that organization's setup alone. A company that adds a second organization for another business unit can therefore reuse its AWS account, but it has to provide a new bucket and a separate KMS key for the newcomer. These are the account-sharing rules for customer-owned storage, the bucket in your own cloud account that the beta Enterprise Frontier Safeguards (EFS) for Claude requires.